**How to map a service's API calls to IAM permissions on Claude Models on Google Cloud (Anthropic managed)**

Claude Models on Google Cloud (Anthropic managed) lists 74 IAM permissions spread over 118 routes. A single service may use only a handful. This procedure finds them, using a document assistant as the example.

**Step 1: write down every route and its permission.** Names take the form `resource.verb`.

- Look up a model: `GET /v1/models/{model_id}` needs `models.get`, and `GET /v1/models` needs `models.list`.
- Upload a document: `POST /v1/files` needs `files.create`.
- Check or retrieve it: `files.get` covers both `GET /v1/files/{file_id}` and `GET /v1/files/{file_id}/content`.
- List documents: `GET /v1/files` needs `files.list`.
- Measure the prompt: `POST /v1/messages/count_tokens` needs `messages.countTokens`.
- Ask Claude: `POST /v1/messages` needs `messages.create`.
- Clean up: `DELETE /v1/files/{file_id}` needs `files.delete`.

**Step 2: separate the read-only permissions.** Those ending in `get` or `list` only read. Here that is `models.get`, `models.list`, `files.get` and `files.list`, all of which the Viewer, User and Admin roles hold. A Viewer could therefore download the uploaded documents.

**Step 3: look at what remains.** `files.create`, `files.delete`, `messages.countTokens` and `messages.create` are limited to Admin and User. The assistant needs `roles/claude.user`.

**Step 4: confirm availability.** Some listed routes might not be available to your organization, so check feature support for each feature that the service depends on.